Consider a cluster where the `inference` namespace already reaches the Claude API through SPIFFE federation and a second namespace now needs access. The recommended layout is a separate federation rule and a separate Anthropic service account per namespace, rather than one rule broadened to cover both. Each rule selects all workloads registered under its namespace by ending the path with `*`. For the first namespace, that means `spiffe://prod.example.com/ns/inference/*` in the rule's `subject_prefix`.